**Tearing down infrastructure from a Claude Code session without prompts**

Draining and removing cluster nodes, changing infrastructure inside a protected IaC (infrastructure-as-code) scope, and applying a plan that destroys resources are stopped by default when Claude attempts them in a Claude Code session running in auto mode. The explicit teardown commands get the same treatment: `terragrunt destroy`, `cdk destroy`, `pulumi destroy`, and `terraform destroy`. The safeguard behind this is the auto mode classifier, a model that judges actions in place of the permission prompts that Manual mode would show you.